Two administrators compare notes at a conference. One runs a Claude Enterprise account that uses customer-managed encryption keys (CMEK). The other's account has a HIPAA-ready configuration. Both want to know whether they can give staff the single assistant that handles quick questions and full projects alike.

In an update dated December 15, 2026, Anthropic said the unified Claude experience, which combines Claude chat and Claude Cowork, had become available for Claude Enterprise organizations with either setup. The steps differ. With CMEK, an Owner can turn it on directly. With a HIPAA-ready configuration there are two steps in order: the Primary Owner first applies the unified HIPAA configuration, and then an Owner can turn the unified experience on. Anthropic's update links to pages on what CMEK covers and what is covered for HIPAA.